Costs pushed a furniture-assembly helper to hand quick questions like "which screw is B?" to a cheaper Claude model, and an outage prompted a backup model too. The developer has already made the history append-only and considers the earlier reasoning safe.

An untouched history satisfies only one of two tests. When a harness (the code that runs the conversation) routes one Claude API conversation to several models, its replayed `thinking` blocks face the model check as well as the prefix check, and the two share the response. The model check asks whether the current model reads blocks from the producing model. The prefix check then asks whether the preceding conversation is unchanged.

Both the cheap route and the fallback route need reviewing pair by pair. If Claude Fable 5.1 hands a turn to Claude Opus 5, its blocks are dropped for that call, without a failed request, as of 2026-09-03.